Researchers using a geology survey's map-generation agent routinely remove finished sessions, then ask operations weeks later to dig a rendered map off the leftover disk. The habit has worked so far on Kubernetes at release 0.16.0, and an upgrade is now on the calendar.

That upgrade can end the habit abruptly. When self-hosted Claude Managed Agents on Kubernetes is upgraded from 0.16.0 or earlier, it can permanently delete the `/workspace` volumes of sessions that were deleted, and also those of sessions lost in a restore.

The files have to be rescued while the old release is still running. First, the team identifies the affected sessions in the log of the dispatcher, the component that manages an environment's sandboxes, doing so for every environment. Then it copies whatever maps it still needs from those sessions' volumes, using its own Kubernetes tools. Only after the copies exist should the upgrade proceed.